**Q: Where do I turn on Claude Tag for our workspace, and where can I read more?**

Set it up for your workspace at claude.ai/admin-settings/claude-tag. More information about it is at claude.com/docs/claude-tag. Anthropic gave both addresses in its August 28, 2026 post "How Anthropic employees use Claude Tag." Claude Tag is the product that brings Claude into chat tools like Slack, so that people can tag @Claude in a thread and get the answer or results posted back there. At the time of that post it was in public beta and available on Team and Enterprise plans, on Anthropic's first-party service.